`/new-sdk-app`, the agent-sdk-dev plugin's command for creating Claude Agent SDK applications, has three tasks in its environment setup step. It creates a `.env.example` file with a placeholder for the API key:

```
ANTHROPIC_API_KEY=your_api_key_here
```

It adds `.env` to `.gitignore`. It also explains to the user how to get an API key from https://console.anthropic.com/.